Renzo is the only developer at a small education startup. He has been asked to let support staff see and guide students' browsers live, and he is unsure which piece to build first.

The customer support co-browsing guide in the partner-built Zoom plugin (anthropics/knowledge-work-plugins on GitHub) gives an order for a Zoom Cobrowse SDK build:

1. Review the Get Started Guide.
2. Set up the auth server using JWT authentication.
3. Integrate the customer page.
4. Deploy the agent portal.
5. Test privacy masking, the feature that hides sensitive customer data from agents.

In the guide's architecture, both the customer browser and the support agent connect to the auth server, which generates JWTs (signed tokens), logs sessions and tracks agents. Its example `/cobrowse-token` endpoint uses role 1 for customers and role 2 for agents. Renzo schedules that server ahead of both pages and puts the masking test last.